**Prefix check: three kinds of change compared**

The prefix check, which the Claude API runs on thinking blocks returned to models with preserved thinking, treats changes according to where they land.

- **`system` or `tools` changed:** every thinking block already in the conversation becomes invalid.
- **Turn 2's message changed:** turn 1's thinking stays valid, and the existing thinking from turn 2 onward becomes invalid.
- **Update added as a new message at the end:** all thinking stays valid.